Tomasz builds a scheduling helper for a landscaping crew. To get weather checks, he tells the model to reply "LOOKUP: city" and then parses that text, which breaks whenever the wording shifts.

Tool use in the Claude API replaces that workaround. A tool is a function that the application describes to Claude as an object with three parts: a `name`, a `description` and an `input_schema`. The `input_schema` has `"type": "object"`, a `properties` map describing each argument, and a `required` list. In Python:

```python
tools = [
    {
        "name": "weather",
        "description": "Get current weather information for a location.",
        "input_schema": {
            "type": "object",
            "properties": {
                "location": {
                    "type": "string",
                    "description": "The location to get weather for.",
                }
            },
            "required": ["location"],
        },
    }
]
```

Tomasz passes `tools=tools` to `client.messages.create` with `model="claude-sonnet-5-5"` (Claude Sonnet 5.5). A lookup then arrives as a `tool_use` block, with the tool's name in `name` and its arguments in `input`.